Two developers on the same team have the same AI tools, yet one ships far more than the other. Their engineering manager wants to close the gap but has no way to measure it.

Canto CEO Wain Kellum described the same pattern in Anthropic's customer story about Canto's use of Claude. Engineering was Canto's early adopter, and across its global engineering team he saw a real disparity in how engineers used the tools and in their output. In some cases early adopters reached 3X the output, and Canto wanted that outcome for every engineer.

Canto's engineering leaders developed and rolled out an impact score metric to measure productivity. Managers then used the metric to train and coach each engineering team on the best way to use skills and agents to get work done as quickly as possible. Kellum said enabling the teams on the tools translated directly into greater impact.